`oxylabs-web-research` is a component of the Oxylabs Web API plugin for Claude that answers a question from live web sources and supplies citations. It uses the Oxylabs Web API in two steps, first searching and then reading the pages. Results are ranked for the target country, and the full pages are read as clean Markdown.